Three of these four Anthropic SDK languages let you substitute your own HTTP client when the SDK client is created, and one does not:

| SDK | Replacing the HTTP client |
| --- | --- |
| Go | `option.WithHTTPClient()` |
| C# | `HttpClient` |
| PHP | `requestOptions: ['transporter' => $httpClient]` |
| Ruby | Excluded |

The HTTP client is the part of the SDK that sends requests to Claude and receives the responses. What a Ruby developer has at construction time is a `proxy` option on `Anthropic::Client.new`.